Output token cost in Anthropic's estimate for content moderation with Claude rests on two assumptions: 3% of the 1 billion monthly posts are flagged, and each flagged message produces 50 output tokens. The total is 1.5B output tokens, or 1,500 MTok (millions of tokens). That comes to $750 USD on Claude Haiku 5.5 and $37,500 USD on Claude Opus 5 or Claude Opus 4.8, and actual costs might differ.